# Recipe: send a task budget from Ruby and classify API failures

**What you get.** A Claude Opus 5.6 request with tools that carries a task budget, which is a token total set through a beta feature of the Claude API, wrapped in error handling that distinguishes a rate limit from an overload.

**What you need.** The Anthropic Ruby SDK, a `client`, and your own `tools` and `messages` arrays.

**Steps.**

1. Call `client.beta.messages.create`. The request needs the `betas:` argument, and that argument is valid on `client.beta` methods only, never on the non-beta path.
2. Put the beta name `"task-budgets-2026-03-13"` in the `betas:` array as a string.
3. Nest the budget in `output_config` under `task_budget`. It is a hash with `type: :tokens` and a `total`.
4. Keep `max_tokens`, `tools` and `messages` in the request. The budget is sent alongside them.
5. Rescue `Anthropic::Errors::APIStatusError` and branch on its `.type` field.

```ruby
begin
  response = client.beta.messages.create(
    model: :"claude-opus-5-6",
    max_tokens: 16000,
    output_config: { task_budget: { type: :tokens, total: 64_000 } },
    tools: tools,
    messages: messages,
    betas: ["task-budgets-2026-03-13"]
  )
rescue Anthropic::Errors::APIStatusError => e
  label = { rate_limit_error: "rate limit", overloaded_error: "overload" }.fetch(e.type, e.type)
  puts "Request failed: #{label}"
end
```

**Notes.** The request holds two token numbers, 16000 in `max_tokens` and `64_000` in the budget's `total`, and they are separate arguments. The lookup hash uses Symbol keys because `.type` returns Symbols such as `:rate_limit_error` and `:overloaded_error`. More types exist than these two, so `fetch` falls back to printing whatever type arrived.